**Product Management plugin for Claude Cowork**

The Product Management plugin is an add-on for Claude Cowork aimed at product work. It helps write feature specs, plan roadmaps, synthesize user research faster, keep stakeholders updated and stay ahead of the competitive landscape. The plugin ships with `/competitive-brief` and other market-analysis skills, which come already structured to build a matrix and score gaps. Where an admin manages plugins, it may not be available yet.